**The Claude Code context window, from startup to compaction**

Everything Claude knows about a Claude Code session lives in the context window. That includes your instructions, the files Claude reads, Claude's own responses, and material that is never printed in your terminal.

The window already has content when you type your first prompt. Claude Code has loaded the system prompt, environment info, your CLAUDE.md files, auto memory (`MEMORY.md`), the names of MCP tools, and the descriptions of your skills. AGENTS.md files can load in place of CLAUDE.md. Your own setup can add to this starting load, for instance through an output style or text passed with `--append-system-prompt`.

Once work begins, the window grows from several directions. Every file Claude reads adds its share. Path-scoped rules, which are rules tied to particular files by `paths:` frontmatter, load automatically when Claude works with a file they match. Hooks contribute too: a PostToolUse hook that fires after each edit, such as one that runs Prettier, puts its output into context.

The `/compact` command shrinks the window by replacing the conversation with a structured summary, after which most startup content reloads automatically. In Anthropic's illustrative example session, 22,225 tokens were in use before `/compact` and 10,195 after it. The smaller figure is made up of the startup content, a 1,725-token summary and the body of one invoked skill. Your own counts will differ with the size of your CLAUDE.md, your MCP servers and the length of the files involved.